A two-value type assertion is how Go programs separate text from the content blocks of a Claude API response. For every block in the `Content` of the message returned by `client.Messages.New`, the program asks whether the block is text and prints its `Text` only when `ok` is true. The Anthropic Go SDK expression for this test is `block.AsAny().(anthropic.TextBlock)`.

```go
// message, err := client.Messages.New(...)
for _, block := range message.Content {
	textBlock, ok := block.AsAny().(anthropic.TextBlock)
	if ok {
		fmt.Println(textBlock.Text)
	}
}
```